**Worked example: how an hourly schedule behaves under load**

A team running self-hosted Claude Managed Agents on Kubernetes has two scheduled deployments, each of which starts a new agent session at set times. One runs hourly and the other every 10 minutes.

**All servers are busy.** People's messages go first, so a due run waits up to 30 minutes and then starts. The 10-minute schedule can come due several times during that wait, and it runs once. If such delays are frequent, the team can add a server or raise `scheduler.max_concurrent_turns`.

**A run hits a rate limit.** For a temporary error like this, the server retries every 2 minutes for up to an hour. The 10-minute schedule is excluded, because a schedule that runs more often than hourly gets no retries.

**Every server is down from 01:30 to 04:20.** The hourly schedule misses 02:00, 03:00, and 04:00. Once service returns, only the latest missed run is eligible, and it must be less than an hour late. The 04:00 run is 20 minutes late, so it starts, and the two earlier ones don't. Searching the server's log for `skipped a deployment's scheduled runs` finds skipped runs.

**Storage after a normal day.** Finished runs' sessions aren't archived by the server, and on Kubernetes each keeps a 10 GiB volume unless `sandbox.workspace.size` is changed. The hourly schedule alone produces 24 sessions, and 24 times 10 GiB is 240 GiB a day until the team frees those volumes.